An onboarding specialist at a software reseller sets up each new client in Salesforce as one company with a dozen people beneath it. His developer wants to send the whole family of records at once. The salesforce-api skill in Anthropic's claude-tag-plugins repository lists `POST /composite/tree/{type}`, which creates a record plus nested children in one call. The limits are 200 total records and 5 levels of depth. The body uses `records[]`, with `attributes.referenceId` labeling records and nested relationship arrays holding the children. For this case the path is `POST /composite/tree/Account`.

A different Salesforce REST API endpoint, `POST /composite/graph`, runs multiple composite graphs in one call, and each graph is its own transaction. It fits the days when the developer has several clients' groups of requests to send together while keeping each group as a separate transaction.